An owner who mentions contractors, W-9, year-end, 1099 or 1099-NEC is treated as needing 1099 prep, while one who asks about safe harbor, quarterly taxes, an estimated payment, how much to set aside, or a quarter from Q1 to Q4 is treated as needing a quarterly estimate. If the wording doesn't settle it, Claude's instruction is to ask whether the user wants the estimate, the 1099s, or both. This keyword routing belongs to the tax-season-organizer skill of Anthropic's Small Business plugin.